**Can a custom tool's result be corrected by sending it again?**

No. A Claude Managed Agents (beta) server takes a repeated result for the same custom tool call, yet the repeat has no effect. Duplicates can be tempting, because you may answer an allowed call immediately on seeing `agent.custom_tool_use`, and a session lacking async tools then still reports `session.status_idle` with `requires_action` for it. That idle event can be ignored. The event that carries your answer, with no need to wait for idle, is `user.custom_tool_result`.